**Embedded charts in Claude.ai reports**

Embedded charts are graphs that Claude generates directly from a user's numbers and places inside a report it creates in Claude.ai. In a quarterly sales report, these might be a month-by-month revenue trend chart and a bar chart comparing the Enterprise, Mid-Market and SMB segments. Because the visuals sit in the document itself, trends and comparisons are immediately visible and the reader has no separate files to switch to.